Claude is to produce a teacher's lesson documents within a single turn, and one of two events sets that turn off. The first is the teacher choosing the full classroom-ready packet, which starts production right away. The second is the teacher approving the quick draft shown in chat, in which case production takes place in the same turn as the go-ahead. Anthropic's `k12-lesson-plan-creation` skill, from the anthropics/k12-teacher-skills repository, names this stage Step 5, Output.